Feedback that reviewers left as comments on a Doc, Sheet, or Slides file is something Claude can read from Drive. The way to get it is to mention the comments when writing to Claude, for example, "What do the comments in the Q3 budget spreadsheet say?" Asking about them in the message is how a user has the Google Drive connector's file reading include comments.